**Worked example: an admin plans a Claude rollout at a nonprofit**

Dana is the admin at a small nonprofit and has been asked to set up Claude for the staff. She builds her study plan from the "Claude for nonprofits" collection on Claude Academy.

She begins with "Getting started with Claude for nonprofits," because it explains how to access Claude's nonprofit pricing, how to connect fundraising and donor management tools, and how to get her team started.

Next she lists the resources meant for admins and blocks out time for them:

- "Claude for Nonprofits: Data handling and your AI use policy," a 25-minute tutorial
- "Claude Enterprise Administrator Guide," a 20-minute tutorial
- "Generate an AI policy," a 15-minute use case
- "Claude Cowork Enterprise Admin Guide," a 20-minute tutorial
- "Scaling workflows with Claude at your organization," a 15-minute tutorial

All five together take 95 minutes.

Dana expects colleagues to ask about donor data, so she also opens the example "Check your AI use policy with Claude." In it, a development associate who takes care with donor information has thank-you letters to write. Before sharing the list or connecting any tools, she asks, "Can I put our donor list into Claude?"

Finally, Dana looks at the four nonprofit webinars on claude.com. She picks "Claude for nonprofits: an admin's guide to data handling and AI policy" and "Claude IT setup for nonprofits" for herself. She passes the other two to staff: the staff guide to making Claude useful on day one, and "moving your workflow beyond chat."